The configuration checklist in plugin-dev's mcp-integration skill has six items for a Model Context Protocol (MCP) server in a Claude Code plugin:

- The server type is specified (stdio/SSE/HTTP/ws).
- The type-specific fields are complete (`command` or `url`).
- Authentication is configured.
- Environment variables are documented.
- HTTPS/WSS is used, not HTTP/WS.
- `${CLAUDE_PLUGIN_ROOT}` is used for paths.

The plugin-dev plugin is published in the GitHub repository anthropics/claude-plugins-official.